A member or group that was added, removed or edited in the identity provider (IdP) may not show the change in a Claude Enterprise organization right away. After the IdP pushes the update to the WorkOS integration, the organization finds it by polling WorkOS once a minute, then works through the update events in a queue. Minutes is the usual wait, and several hours is possible when system traffic is high. This eventually consistent process is automatic SCIM syncing.